Someone looking for company background in the finished report would turn to pages 6-17, the "Company 101" part, and would find the Financial Analysis right after it on pages 18-30. Ahead of both come the single-page Investment Summary on page 1 and, on pages 2-5, Investment Thesis & Risks. This order is the report layout prescribed by Task 5 (Report Assembly) of the initiating-coverage skill, which ships in the equity-research plugin of anthropics/financial-services.